Inside a hotel-furniture manufacturer, the training team wants Claude to turn assembly manuals into practice questions. The company uses Amazon Bedrock, but the two developers on the team have no wish to look after AWS keys, IAM roles (AWS's permission identities) or account-level permissions for one small tool.

Claude on Bedrock's `bedrock-runtime` endpoint accepts a second kind of authentication: a bearer token, used in place of AWS credentials. It is useful in this kind of corporate setting, where a team needs Bedrock access without managing credentials, roles or account permissions.

The team can supply the token in either of two ways. They can set the `AWS_BEARER_TOKEN_BEDROCK` environment variable, which the Anthropic SDK reads when it resolves credentials from the environment. Or they can pass the token to the client, as in Python:

```python
from anthropic import AnthropicBedrock

client = AnthropicBedrock(
    api_key="your-bearer-token",
    aws_region="us-west-2",
)
```